Eight developers on Amara's team use a migration guide every day in Claude Code, passing it a table name and letting it run a command for context. She is about to strip out those moving parts so that pull request reviews can read the guide.

That would affect her teammates. The guide is a skill, and Claude Code's Code Review neither runs its `!` commands nor fills in `$ARGUMENTS`. Editing the skill's `!` commands, `$ARGUMENTS`, or links to suit reviews also changes how it works in Claude Code.

Since the team relies on them, Amara leaves `SKILL.md` alone. She copies the guidance into `review-migrations.md` at the repository root and includes that file in `REVIEW.md`, the review instructions file, in place of the skill:

```markdown
@review-migrations.md
```

Code Review includes the file when it reads `REVIEW.md` from a protected branch.